The environment key is the credential used by a worker serving a Claude Managed Agents self-hosted environment (`config.type: "self_hosted"`, where tools run in your container). You generate it in the Console, on the page for that environment. Its value has the form `sk-ant-oat01-...`, and the worker receives it through the variable `ANTHROPIC_ENVIRONMENT_KEY`. A Python worker reads it like this:

```python
import os

environment_key = os.environ["ANTHROPIC_ENVIRONMENT_KEY"]
```